A judge step in `/math-proof:siege` is one launch of the judge sub-agent, which writes the questions for workers and keeps the ledger of claims in this math-proof plugin skill. If a judge step comes back errored or interrupted, it is relaunched once, immediately. If the same step fails twice in a row, either by erroring out or by writing none of its files, the run stops and the orchestrating session reports where things stand.